Five fields go into the JSON body that renews a customer's tokens in Claude Platform Linked billing (beta). Three authenticate your app: `client_id` (for example `clid_01ABcDeFgHiJkLmNoPqRsTuV`), `client_assertion_type` with the value `urn:ietf:params:oauth:client-assertion-type:jwt-bearer`, and `client_assertion`, a JWT that your identity provider issues for the app's **Expected audience**. The `refresh_token` field carries the customer's token, and `grant_type` names the `refresh_token` grant. POST the body to `https://auth.claude.com/v1/oauth/token` with an HTTP client, since the SDKs don't cover that host.